# Code review: environment for a non-interactive Claude Code job

The change under review sets the environment for a job that runs Claude Code with `-p` in auto mode, reaching the Anthropic API through a gateway:

```bash
export ANTHROPIC_BASE_URL="$GATEWAY_URL"
export CLAUDE_CODE_DISABLE_EXPERIMENTAL_BETAS=1
```

**Comment on line 2.** Auto mode's server-side checks are the classifier checks the server runs on actions before they execute. With `CLAUDE_CODE_AUTO_MODE_SERVER` unset, this variable generally turns them off before February 16, 2027. From that date they stay on for the Anthropic API, whether the connection is direct or goes through `ANTHROPIC_BASE_URL` as it does here. Remove the line if the gateway doesn't need it.

**Comment on the Claude Code version.** To keep auto mode's checks, finish this before February 16, 2027: update each Claude Code install this job uses to v2.1.345 or later, have the gateway pass the server's checks through, restart, and test on v2.1.345 or later whether the server checks this setup. An older version can hit a permission prompt, a denial, or a request error from that date.

**Comment on the fallback.** If the server's checks never reach this job, moving it to plan mode won't help when plan mode uses auto mode's checks, because it yields the same approval prompts or denials. For `-p` runs like this one, and for Agent SDK runs, the alternative is `dontAsk` mode with allow rules. Interactive users can switch permission modes instead.

**Verdict.** Changes requested.